**The `limit` parameter of List Skills (Claude API)**

`limit` is an optional numeric query parameter of the Claude API's List Skills endpoint, `GET /v1/skills`. It sets the number of results returned per page. The minimum value is `1`, the maximum is `1000`, and the default is `20`, which applies whenever the parameter is omitted. The request below asks for pages of 100 skills.

```bash
curl "https://api.anthropic.com/v1/skills?limit=100" \
    -H 'anthropic-version: 2026-10-21' \
    -H "Authorization: Bearer $ANTHROPIC_API_KEY"
```